**Picking up a remote session from the terminal**

Elliot, an indie developer with a claude.ai subscription, left a remote Claude Code session working on a bug. Back at his desk, he wants to continue it from his terminal. Until now he has copied chunks of the conversation into a fresh local session and explained the context again.

Two slash commands, typed at the Claude Code prompt, serve him here. Claude Code 2.1.0, dated January 7, 2026, added `/teleport` and `/remote-env`, allowing claude.ai subscribers to resume and configure remote sessions.

```text
/teleport
/remote-env
```

Elliot uses `/teleport` to resume the remote session and `/remote-env` when he needs to configure remote sessions. The commands were introduced for claude.ai subscribers, a condition he mentions when a friend without a subscription asks whether the same steps apply to her.